The output contract of `k12-lesson-differentiation`, a skill for tiering lessons in Anthropic's `anthropics/k12-teacher-skills` repository, governs how scaffolds (built-in supports) are shown on below-tier documents, the pages for students below proficiency level. It forbids "Any header, label, or aside that distinguishes scaffolded tasks from unscaffolded ones." The approved alternative is for the organizer, annotation frame or sentence support to simply appear as part of the task layout.